**Vertex endpoints in the Anthropic Go SDK**

The Vertex integration of the Anthropic Go SDK (`anthropic-sdk-go`) expanded its endpoint options in two separate releases. Version 1.5.0, published 2025-07-03, brought support for the global region endpoint. Version 1.30.0, published 2026-04-03, added support for the US multi-region endpoint. Releases between those two versions include the global endpoint but not the US multi-region one.